Getting Claude's final answer after its tool calls have run takes a single `await` in the Anthropic TypeScript SDK. The awaited value is a message with `content` blocks, and checking `block.type === "text"` picks out the ones carrying text. Below, `calculateSumTool` stands for a tool made with the `betaTool()` helper.

```typescript
const finalMessage = await client.beta.messages.toolRunner({
  model: "claude-opus-5-6",
  max_tokens: 1024,
  tools: [calculateSumTool],
  messages: [{ role: "user", content: "What's 15 + 27?" }]
});

for (const block of finalMessage.content) {
  if (block.type === "text") console.log(block.text);
}
```

The call running the loop is `client.beta.messages.toolRunner`, the beta tool runner.